The LOAD-CLAIMS guide of the anthropics/healthcare fraud-detection skill handles claims stored in Postgres, Snowflake, SQL Server, BigQuery or Oracle by having Claude ask for a read-only connection string, or for `psql`/`sqlcmd` credentials. Claude then samples a table with DuckDB, where `<conn>` is the connection string and `<t>` the table:

```
duckdb -c "ATTACH '<conn>' AS src; DESCRIBE; SELECT * FROM src.<t> LIMIT 100"
```

The guide notes that DuckDB has native scanners for most of these databases.